**README: `hello.sh`, a greeting to the Claude Messages API**

**Purpose.** This script sends one short message to `claude-opus-5-6` over plain HTTP. It borrows your login from `ant`, the Claude API's command-line tool, which is possible because `ant auth login` credentials authenticate direct requests as well as `ant` commands.

**Requirement.** Install `ant` and run `ant auth login` before the first use.

```bash
#!/bin/bash
ant auth status

curl https://api.anthropic.com/v1/messages \
  -H "Authorization: Bearer $(ant auth print-credentials --access-token)" \
  -H "anthropic-version: 2026-10-21" \
  -H "content-type: application/json" \
  -d '{
    "model": "claude-opus-5-6",
    "max_tokens": 256,
    "messages": [{"role": "user", "content": "hi"}]
  }'
```

**What it calls.** Two `ant auth` subcommands appear. `ant auth status` runs first and reports the organization and workspace of the current login. `ant auth print-credentials --access-token` runs inside the header and hands `curl` the access token of the active profile.

**What it sends.** The request follows Anthropic's example. Its JSON body goes to `/v1/messages` through `-d`, selects `claude-opus-5-6`, sets `max_tokens` to 256, and includes one `user` message reading `"hi"`.

**If the status output shows a warning.** An environment variable can outrank the login, and `ant auth status` says so when that happens. The script does not stop on the warning, so read the first lines of output.

**Where not to run it.** Keep `hello.sh` out of CI jobs. Those should reach the Claude API through Workload Identity Federation.